**Q: I ran `/remote-env` in Claude Code expecting it to launch a cloud session, or at least let me edit the environment. It showed a list and that was it. What did I miss?**

Nothing; choosing from that list is all the command does. `/remote-env` opens a picker of your existing cloud environments, and the one you select becomes the default for cloud sessions you create from the CLI. To actually start a session afterward, use a command such as:

```text
claude --cloud
```

The command doesn't start a session, and it can't add or edit environments. To create an environment or change its settings, use the environment selector, the control that shows which environment a session uses in the Desktop app, the mobile app and at claude.ai/code.